**Q: I switched my Claude Managed Agents environment from unrestricted to limited networking, and now the create call returns a 400. The config lists a few pip packages. What did I miss?**

Most likely `allow_package_managers`. When an environment sets `packages`, limited networking needs `"allow_package_managers":true`, and without it the create call is a 400. The booleans in the limited networking object default to false, so leaving the field out is the same as turning it off. The full shape is:

```json
{"type":"limited","allowed_hosts":["api.example.com","*.example.com"],"allow_mcp_servers":true,"allow_package_managers":true}
```

`allow_mcp_servers` has the same false default. Check `allowed_hosts` as well: its entries are hostnames only, with no scheme, so write `api.example.com` without `https://` in front. A wildcard form such as `*.example.com` is accepted.